Two mistakes are common to avoid when letting a Claude Managed Agents (beta) agent launch multi-agent runs. The first is giving it the ability with no instruction about timing. The second is instructing it to launch a run for every request, which spends tokens on each participating agent even when the task is small. Both are avoided by pairing a conditional sentence in the `system` prompt, one that names the kinds of task deserving a run, with the `workflows` setting that enables dynamic workflows.